**I put `headers` at the top of my `server.json`, right under `version`, since it feels like server-wide config. Is that where the MCP Registry expects it?**

No, move it one level down. In a `server.json` for the MCP Registry (currently in preview), `headers` belongs inside an individual entry of the `remotes` array, which lists the remote endpoints of the server. It sits beside that entry's `type` and `url`:

```json
{
  "$schema": "https://static.modelcontextprotocol.io/schemas/2025-12-11/server.schema.json",
  "name": "com.example/acme-analytics",
  "title": "ACME Analytics",
  "description": "Real-time business intelligence and reporting platform",
  "version": "2.0.0",
  "remotes": [
    {
      "type": "streamable-http",
      "url": "https://analytics.example.com/mcp",
      "headers": [
        {
          "name": "X-API-Key",
          "description": "API key for authentication",
          "isRequired": true,
          "isSecret": true
        }
      ]
    }
  ]
}
```

Placed there, the property tells MCP clients which HTTP headers to send.